A help-desk product has an agent close stale tickets overnight through an MCP server. In testing, the developer approved tool calls from her open app. Now that the agent starts on a timer, mornings reveal a run stuck at its first ticket.

The cause is that no client is attached when a scheduled deployment fires in Claude Managed Agents (beta header `managed-agents-2026-04-01`). Some tool calls pause for approval: those under `auto` where no determination was reached, and those under `always_ask`, which is the default for MCP tools. With nobody connected to respond, the run waits indefinitely.

The fix is a webhook handler for the `session.status_idled` event, which answers the pending call on the developer's behalf. If the deployment has async tools enabled, that webhook might not fire for such a call, so she should also list the events of sessions whose status is `running`.